`platform = "bedrock"` directs the Anthropic Terraform provider to Claude Managed Agents on Amazon Bedrock. The block requires `platform`, `aws_region` and `aws_account_id`, while `workspace_id` is optional. The value of `aws_region` has to be one of the AWS regions where Claude Managed Agents is available. Here is a block with all four arguments set:

```hcl
provider "anthropic" {
  platform       = "bedrock"
  aws_region     = "us-east-1"
  aws_account_id = "123456789012"
  workspace_id   = "proj_01AbCdEf23GhIj"
}
```